Two requests about Claude API prompts sound alike but are handled separately in latency optimization. One developer asks whether the prompt can be cut down; another has already fixed the model and effort level and wants to reword the prompt. Both get an answer about their own code first, and for the second that answer says where wording can shorten the wait and where it can't. The request to cut the prompt belongs to the input-tokens lever, and the request to reword it belongs to the output-tokens lever.